tinyfish-authenticated is the component of the TinyFish plugin for Claude that automates websites the user is logged into. It works with two TinyFish features, Browser Context Profiles and Vault credentials. The component is meant for tasks that need a signed-in session, for example logging in to an authenticated website or an account portal.